One printed `OK` decides whether a Claude Enterprise MCP tunnel on Docker Compose may go on switching to a certificate authority (CA) that setup added. If that word doesn't appear, stop and leave every CA unrevoked. Produce it on the first host, in the install's deployment directory, using OpenSSL 3:

```bash
sudo openssl verify -no-CApath -no-CAstore -CAfile data/ca.crt data/tls.crt
```

The two paths are where the install stores its files: the CA in `data/ca.crt` and the proxy's server certificate in `data/tls.crt`. Research preview tunnels qualify only on release 3.0.0 or later.